**Python code that opts in to an experimental Claude feature**

Opting a Python request in to an experimental Claude API feature takes no header handling, because the Claude Python SDK writes `anthropic-beta` itself. The developer supplies the beta name, such as `context-management-2025-06-27` for context editing, and calls through the beta namespace:

```python
client = Anthropic()

response = client.beta.messages.create(
    model="claude-opus-5-6",
    max_tokens=1024,
    messages=[{"role": "user", "content": "Summarize the rules of chess."}],
    betas=["context-management-2025-06-27"],
)
```

Two pieces do the work here: the method `client.beta.messages.create` and its `betas` list.